**Q: We just hooked up a new document system. I suppose I have to redo the entire litigation-legal interview for the plugin to notice it?**

You don't. The `cold-start-interview` skill in the litigation-legal plugin (anthropics/claude-for-legal) has a flag for this case:

```
/cold-start-interview --check-integrations
```

It re-scans the available MCP (Model Context Protocol) connectors and refreshes the `## Available integrations` table in your practice profile CLAUDE.md without re-running the full interview. It is meant for use after you set up a new connector: DMS, document storage, Gmail, scheduled-tasks or CLM.

The skill's other flag, `--redo`, is the heavier option. It re-runs the full interview and overwrites the practice profile at `~/.claude/plugins/config/claude-for-legal/litigation-legal/CLAUDE.md`.